Writing `interface ChatTurn { role: string; content: string }` looks harmless, but it duplicates something that a Claude API project in TypeScript already has installed. The guidance is to avoid redefining equivalent interfaces for API data structures, whether they describe history entries, messages or tools. The SDK's own types fill those roles: `Anthropic.MessageParam`, `Anthropic.Message`, `Anthropic.Tool` and others, all reached through the default import.

```typescript
import Anthropic from "@anthropic-ai/sdk";

function addTurn(log: Anthropic.MessageParam[], text: string) {
  log.push({ role: "user", content: text });
}
```